`DeletedRBACGroupMember` is the object that the Claude API's Remove RBAC Group Member endpoint returns after taking a User out of an RBAC Group. It has three fields: `type`, the deleted object type; `rbac_group_id`, a string; and `user_id`, also a string. An example looks like this:

```json
{
  "rbac_group_id": "rbac_group_012rppKaSVsmTo6NqRDXQXNF",
  "type": "rbac_group_member_deleted",
  "user_id": "user_01WxYzAbCdEfGhJkMnPqRsTu"
}
```

The endpoint is available only to Claude Enterprise organizations and cannot alter identity-provider groups (source type `"scim"`).